**Claude Design messages in Claude Code**

Claude Code can display three messages connected with Claude Design:

- `has closed, so this server no longer works`
- `This design system moved to Claude`
- `This design system is moving to Claude`

All of them relate to the migration from standalone Claude Design to Claude. The support article "Migrate from standalone Claude Design to Claude" covers them, at https://support.claude.com/en/articles/17440474-migrate-from-standalone-claude-design-to-claude.